**`tag_value_not_on_list`**

`tag_value_not_on_list` is a `400` error code in the Claude Admin API's project tags beta. It applies to a tag key that takes only values on its list, and it means that the value you sent isn't active on that list. Add the value to the list. If the value is there but archived, have an owner restore it.